**Q: Do rate-limit retries count as Claude API latency? It isn't the model being slow.**

They count, because the user waits through them. In the approximate equation for a task's wall-clock time, a rate-limit retry falls into the last term:

```
task time = calls × time to first token + output tokens ÷ output speed + everything else
```

"Everything else" is what happens outside the model. Besides retries, it holds tool execution, the network, queues, a compaction and your application's own processing. Spending less time there is one of the five ways to shorten a task, alongside fewer calls, a shorter time to first token, fewer output tokens and faster output.